**An input-required response cannot omit both fields**

A result with `"resultType": "input_required"` that holds neither requests for the client nor state to echo back violates the MCP 2026-07-28 specification. The schema marks each of the two fields as optional when taken separately, but the server requirements of Multi Round-Trip Requests (MRTR) forbid leaving out both at once. Every `InputRequiredResult` must contain `inputRequests` (the map of server requests), `requestState` (the opaque server string) or the pair.